Rafael has approved hosts and project folders listed for a logistics company's developers, but some of them use Windows PCs and others connect to Linux servers he doesn't fully control. He wants to know what Claude's shell commands could do on machines that can't enforce his lists, and how to prevent it.

In a Claude Desktop Code session, a shell command that runs unsandboxed can reach hosts outside `allowedEgressHosts`, change files outside `allowedWorkspaceFolders`, and read files outside the working directories.

He has a control for each group. For devices where the sandbox can't run, such as the Windows PCs (Claude Code doesn't sandbox shell commands on Windows), he turns off Code in the configuration he deploys to them. For the SSH hosts, he can refuse sessions where the sandbox from his policy can't start.